A sailing school keeps each student's running conversation with its Claude-based study coach in a message thread. Instructors ask for a summary to replace the history right after every practical lesson, at a moment the app picks.

Choosing the moment is what on-demand compaction does: in this Messages API beta (select models, header `compact-2026-09-04`), the application sends the `compaction` parameter and gets back a summary block that stands in for the old messages. It is not available with message threads, so the school cannot use it on these conversations as they are built.

Threads do have another route on three platforms. On the Claude API, Claude Platform on AWS and Claude in Microsoft Foundry, a thread accepts one form of threshold compaction, which is compaction at a token threshold. Summaries timed to lesson endings would require running those conversations without threads.